**Does the order of content in a request affect prompt caching? If so, what order?**

It does, because caching is prefix-based: a request reads from cache only up to the first byte that differs from a previous request. Anthropic's guide to effective commerce agents (September 2, 2026) therefore arranges a request in three segments by how often each changes.

1. **Global** comes first and holds most of the system prompt and the tool definitions. Keep it byte-identical across turns and sessions, and put a cache breakpoint at its end.
2. **Session** follows, with per-user context and conversation history. These differ between sessions and stay stable within one.
3. **Volatile** is last and covers anything that changes within a session, such as the current time.